# Worked example: setting up MCP servers in Claude Code on a first day

Priya clones her team's repository. Its `.mcp.json` defines two remote Model Context Protocol (MCP) servers for Claude Code: one sends the header `Bearer ${API_KEY}`, and the other sends `Bearer ${ANTHROPIC_AUTH_TOKEN}`.

She begins with `claude mcp list`. The first server carries a missing-variable warning, because `API_KEY` is unset on her machine and the reference has no default. Two remedies exist: set the variable, or add a `:-default` fallback. She sets `API_KEY` to the key she was issued.

The second server draws no such warning, yet Claude Code reports a failed connection. `ANTHROPIC_AUTH_TOKEN` belongs to the credential variables that read as empty, silently, in a remote server's `url` and `headers`. The server was sent `Bearer ` with no credential attached, and servers usually answer that with a `401`. Priya asks the entry's author which credential the server actually expects.

Her last task is GitHub access. GitHub's remote MCP server expects a GitHub personal access token in a header, so she generates a fine-grained token covering the repositories Claude should work with and substitutes it for the placeholder in this command:

```bash
claude mcp add --transport http github https://api.githubcopilot.com/mcp/ \
  --header "Authorization: Bearer YOUR_GITHUB_PAT"
```

After `/mcp` shows a checkmark on the `github` row, she types "Show me all open PRs assigned to me". The same connection lets her ask Claude Code to review a PR or create an issue.